The OpenShell Policy Advisor guide (NVIDIA, v0.1.2) defines the narrowest rule as "exact host, exact port, exact binary when known, exact method, and the smallest safe path." Once the agent has submitted a proposal with such a rule, it saves `accepted_chunk_ids` from the response and tells the developer what it proposed. It then makes this call for each accepted chunk ID and acts on the result:

```
GET /v1/proposals/{chunk_id}/wait?timeout=300
```